The treasurer of a community theater needs a budget spreadsheet, a slide deck for the board, and a PDF summary for donors by Friday. She has no time to write special instructions or set anything up for Claude, and she wonders whether it has built-in help for these file types.

It does, through Anthropic skills. Skills are folders of instructions, scripts, and resources that Claude loads for specialized tasks, and Anthropic skills are the ones that Anthropic itself creates and maintains. They include enhanced document creation for Excel, Word, PowerPoint, and PDF files.

Anthropic skills are available to all users, and Claude invokes them automatically when they are relevant. The treasurer simply asks Claude for the Excel budget or the PowerPoint deck, without naming a skill. Code execution must be enabled for skills to work.